# Troubleshooting: "Claude can’t read your saved key" in Claude Desktop on 3P

**Symptom.** Claude Desktop on third-party (3P) shows the banner **Claude can’t read your saved key** and doesn't start sessions. Connectors set in the same saved configuration aren't listed or started.

**Cause.** The app can't decrypt the saved API key that its connection uses. The saved file stays as it is, and the connectors return once the app can decrypt the key.

**When a restart is the first step**

* Secure storage wasn't available at launch. On Linux, for example, the app can start at login before the keyring does. Restart once secure storage is available. The key doesn't need to be entered again.
* The app couldn't access the macOS keychain at launch, for example because the user dismissed the prompt. Restart, and enter the password or click **Allow** if macOS asks. Enter the key again only if the banner stays.

**When the key must be entered again**

Have the user enter the key in the in-app configuration window and then restart the app after any of these events:

| Area | Event |
| - | - |
| Any device | The application-data directory was copied or restored to another device or OS user account without its secure storage, for example by a setup script, disk image, or profile template |
| Windows | The profile was rebuilt, roamed without the user's DPAPI keys, or belongs to a local account whose password an administrator reset |
| macOS | The login keychain was reset, or the Claude Safe Storage item was removed from the keychain |
| Linux | The desktop environment changed: a key saved under GNOME Keyring can't be decrypted in a KDE session, or the reverse |
| Rollback | Versions earlier than Claude Desktop 4.29.0 send the encrypted text as the key, and the provider refuses it |